**What would `sources.reply_mode` show on a Claude Tag Slack channel where nobody ever picked a reply mode?**

With `include_inherited=true`, it shows `default`. In the Anthropic Terraform provider, `sources.reply_mode` is a read-only attribute of the `anthropic_beta_claude_tag_slack_channel` resource. It reports the settings level that the channel's `reply_mode`, the setting for how Claude takes part in the channel, comes from. When the channel stores a reply mode, that level is the channel. When the channel stores no mode and `include_inherited=true` is in effect, meaning that the settings applying in the channel are reported, the level is `default`.

A workspace cannot be given a reply mode, since only a channel takes one.